**Greeting, ping/pong and prefixed actions over the Zoom command channel**

Plain strings can serve as a small protocol on the Zoom Video SDK command channel. One pattern greets every participant upon joining, from `onSessionJoin()`. A second replies `pong` to `ping`, addressed to the sender alone. A third checks for the prefix `action:` at position 0 and treats the text from index 7 onward as the action. All three appear in `MyDelegate`, the sample delegate of the Windows example in the Zoom plugin within Anthropic's knowledge-work-plugins repository.

```cpp
m_cmdHandler->SendToAll(L"hello");
m_cmdHandler->SendToUser(sender, L"pong");
if (cmd.find(L"action:") == 0) {
    std::wstring action = cmd.substr(7);
}
```